**Matching values to fields in a review notice response**

The value `"response_requested"` appears nested in the example response of Get Review Notice (`GET /v1/compliance/review/notices/{notice_id}`, beta Compliance, Claude API), inside the object `{"type": "response_requested"}` held by `kind`. The value `"compliance_review_notice"` sits at the top level, in `type`. A timestamp such as `"2019-12-27T18:11:19.117Z"` fills two fields, `created_at` and `respond_by`, while an array of strings fills `case_ids`. These fields are part of the `BetaComplianceReviewNotice` object, which holds one message that Anthropic sent to an organization.